Website Auditor is a plugin listed on the Claude marketplace that brings together two kinds of checks: AI visibility and site audits. AI visibility here means how a website shows up in AI assistants, and the plugin lets a user see whether ChatGPT, Perplexity, Claude and Gemini recommend that site. Its marketplace page is at claude.com/marketplace/plugins/website-auditor and carries an "Add to Claude" link.